**Commits from our self-hosted Claude Code runner are all authored by "Claude". Can they also credit the person who started the session? Mine don't seem to.**

They can. With `--configure-git`, the runner points `core.hooksPath` at a hooks directory it manages. The `commit-msg` and `prepare-commit-msg` hooks there add a `Co-authored-by:` trailer for the session's creator, built from the email in `CCR_SESSION_ACCOUNT_EMAIL`.

Two cases can explain a missing trailer on session commits. When that variable is unset, the trailer is omitted. When your image already sets `core.hooksPath` and the runner doesn't use Anthropic-managed git (the git proxy), the runner keeps your setting, skips installing its hooks, and prints a `[runner:git]` warning. Self-hosted environments are a public beta for Team and Enterprise plans.